When someone runs Claude Code or Cowork on their own computer, or works in a Claude add-in, while signed in with a Claude Enterprise account, the organization can retrieve the transcript through Anthropic's Compliance API. An existing Compliance Access Key with `read:compliance_user_data` is the credential for the request. The API has two endpoint families for sessions, one local and one remote, and sessions of this kind come from the local session endpoints.